Thousands of times a day, a ferry operator's booking assistant sends the Claude API an identical block of tool definitions: timetables, fares, vehicle slots, refunds and more. The list is long, it changes rarely, and the developer does not want to cut any of it.

Prompt caching is the Claude Platform choice for a tool list that is large but fixed. The definitions are cached once, and that cached prefix (the unchanging opening part of the request) is reused across thousands of later requests, reducing what the operator pays for those tokens. The approach rests on stability: it fits when definitions stay the same from request to request. Caching does not make the definitions smaller, so they still occupy the same share of the context window. Cache writes cost 25 percent more than base input pricing.